**Q: I heard Claude can write 300k tokens in one response now. Does that work with Claude Haiku 4.5?**

Claude Haiku 4.5 is not among the models listed for it. The 300k output limit is a beta feature of the Message Batches API, enabled with the `output-300k-2026-03-24` beta header. The listed models are:

- Claude Opus 5.5, Opus 5, Opus 4.8, Opus 4.7 and Opus 4.6
- Claude Sonnet 5.5, Sonnet 5 and Sonnet 4.6
- Claude Haiku 5.5

For Claude Haiku 4.5, the stated maximum output is 64K tokens on the synchronous Messages API. To get up to 300k output tokens from a Haiku model, use Claude Haiku 5.5, submit the work through the Message Batches API, and include the beta header.